**`computer_toolset_20260801` for computer use on Claude Fable 5.2**

`computer_toolset_20260801` is the computer use toolset to declare in `tools` on Claude Fable 5.2. It takes the place of the older tool type:

```text
computer_20251124          (before)
computer_toolset_20260801  (after)
```

Claude Fable 5.2 returns a 400 error for `computer_20251124` on all platforms but Amazon Bedrock. Changing the declaration is only part of the job, since the agent loop, the application code that carries out Claude's tool calls, also has to be updated for the toolset.